The Source & Derivation column of the Appendix in S&P Global's earnings-preview-beta report template has strict rules for data. Raw S&P data such as revenue, EPS, prices and market cap is labeled "S&P Capital IQ" and followed by the specific MCP function call with its parameters; the label alone is never enough.

```
get_financial_line_item_from_identifiers(identifier='WMT', line_item='revenue', period_type='quarterly', period='Q3 FY2026')
```

Calculated values, including margins, growth rates, P/E and returns, show the full formula in the `formula` CSS class, and every number in that formula is a clickable link to its own appendix row.